Sanjay, a mobile developer, asks Claude Code in his terminal to check a payment provider's changelog. Claude reports that the page was blocked, yet no question ever appeared on his screen.

His session is in auto mode, the default for terminal and VS Code sessions. In that mode WebFetch, the tool that looks things up on web pages, shows no prompt unless an `ask` rule matches the domain. A classifier reviews each fetch and can block it.

Sanjay has two ways forward. He can add an allow rule for the domain to a settings file:

```json
{
  "permissions": {
    "allow": ["WebFetch(domain:example.com)"]
  }
}
```

If the classifier was what blocked the fetch, he can also open `/permissions` in the terminal, go to the **Recently blocked** tab and approve the fetch there so that Claude can retry.